**I'm new to this, and I figured each ability group would get its own list of tasks in the JSON file. So is `t1` for the lower group, `t2` for the middle one, and so on?**

No, the numbers count tasks, not groups. In the science mapping of Anthropic's `k12-lesson-differentiation` skill (GitHub repository anthropics/k12-teacher-skills), the keys `shared.t1` through `tN` in `differentiation.json` hold the investigation and CER (Claim, Evidence, Reasoning) tasks shared by all tiers, one task per key. Each task is faceted into two parts:

```
{teacher: "the difficulty and what to watch for, as a plain sentence", student: <the task>}
```

The `teacher` part is a plain sentence giving the difficulty and what to watch for. The `student` part is the task itself.